A solo developer named Tomás is exposing his folder of research notes to AI agents through a Model Context Protocol (MCP) server. He is about to make up his own naming scheme for the notes and wonders whether the protocol already has a convention for things arranged like files and folders.

It does. MCP Resources already address content by URI, and the MCP specification defines the `file://` scheme as identifying "resources that behave like a filesystem". His notes match that description, so he can publish them as Resources under `file://` URIs.

The charter of the MCP Filesystems Working Group names this existing scheme as one motivation for its work. The other is that agent platforms are converging on presenting services to models as filesystems. The group intends to build on Resources by aligning them with general filesystem semantics.